# Briefing: How a Conversation Is Built in commerce-agents

The CLAUDE.md file of the anthropics/commerce-agents repository sets design rules for its shopping agent and merchant agent. Four of them govern what happens during a conversation.

**Ownership.** One model owns the conversation. Instructions for that model have three possible homes: a tool description, the prompt or a skill. How often a rule applies decides which of the three it goes in.

**Request shape.** The static prompt and the `tools[]` array are the same bytes on every turn. Data that varies per request is not written into them. It goes in a fenced system message placed after the user's message. History is append-only. This loop has a condition attached: a model before 5.5 gets a different one, documented under "Earlier models" in `docs/deployment.md`.

**Interface output.** UI is produced through presentation tool calls. The server validates each call and fills it in, and the result is streamed as `ui` events.

**Safety limits.** Four rules constrain what the agents can do:

- Content from third parties is treated as fenced data.
- Writes are provenance-gated and capped, and those limits are enforced in code.
- `checkout` charges nothing. According to the repository's README, it renders the cart for the host to complete.
- Merchant writes apply only through host approval. The README describes every merchant write as staged until a person approves it.

The README adds that business rules, authorization and compliance belong to the deployment.